**How to sign in to Claude Code inside a sandbox**

Claude Code normally receives a browser sign-in by listening on `127.0.0.1`. If it runs in a sandbox where it can't listen there, you have three ways forward.

**Paste the code.** When you see `The browser can't return the sign-in to Claude Code automatically. After you sign in, paste the code shown.`, the sign-in is still in progress and needs no fix first. Claude Code won't launch a browser, so:

1. Open the URL printed below the notice in a browser.
2. Sign in there.
3. Copy the code that the browser shows and enter it at `Paste code here >`.

**Skip the browser.** With a claude.ai subscription, generate a token on a machine where sign-in works:

```bash
claude setup-token
```

Then set the printed token as an environment variable on the machine where the sandboxed Claude Code runs:

```bash
export CLAUDE_CODE_OAUTH_TOKEN="<token printed by claude setup-token>"
```

If you don't use a claude.ai subscription, set a key from the Claude Console:

```bash
export ANTHROPIC_API_KEY="<key from the Claude Console>"
```

**Restore the automatic return.** Check that the sandbox's policy allows listening on local ports, then sign in again. Should the notice keep appearing in a place where listening ought to work, run `/feedback`, so that the report includes your environment details.